Wanting careful reasoning but short replies, the author of a tax-bracket explainer for freelancers gives Claude 6000 tokens to think with and caps the response at 2000. Every Claude API call returns a 400.

The feature is extended thinking, where `budget_tokens` sets the thinking budget. The API rejects a request when `budget_tokens` >= `max_tokens`, so `max_tokens` must be strictly larger; equal values fail too. These two fields pass that check:

```json
{
  "max_tokens": 9000,
  "thinking": {"type": "enabled", "budget_tokens": 6000}
}
```

`max_tokens` must also stay within the model's limit. On Claude Opus 5.6, Claude Sonnet 5.6, Claude Opus 5.5, Claude Opus 5, Fable 5/5.1/5.2 and Opus 4.8/4.7, this form of `thinking` is removed and returns 400 whatever the numbers are. Those models take `thinking: {type: "adaptive"}` instead.